Model Context Protocol (MCP) proposals, known as SEPs, were once handled through GitHub Issues. That process gave way to one in which a contributor writes a markdown file in the specification repository's `seps/` directory and submits it by pull request, and this became the canonical route for authoring, reviewing and accepting an SEP. The change was made by SEP-1850, "PR-Based SEP Workflow", which was accepted on 2025-11-28 and is now kept as a historical record with Final status.